**`state.reason` on a disabled destination**

`state.reason` is a read-only field on a disabled Claude API telemetry destination (an OpenTelemetry endpoint that receives an organization's spans). It says whether a caller or the API disabled the destination and, when the API did, why. Its `type` is `caller`, `sustained_failure`, `invalid_address` or `redirect`. The value `caller` means that an update set `state` to `disabled`.

```json
"state": {
  "type": "disabled",
  "reason": {
    "type": "caller"
  }
}
```